**Q: Running JS with the Messages API browser tool: which fields, and where does the script go?**

The script goes in `text`. For the `javascript_exec` action of the Claude Messages API browser toolset, the input object is `BrowserJavaScriptExecInput`, and it has just two fields. `text` is a string holding the JavaScript to execute in the page context. `tab_id` is optional (a string or null) and names the tab to act on, falling back to the active tab when left out. A minimal input therefore carries only the code:

```json
{ "text": "typeof window" }
```

The action returns the value of the last expression in `text`, so the code should not use `return`.